Although it enumerates versions, `GET /v1/agents/{id}/versions` on Claude Platform on AWS is not authorized by a `List` action. The IAM action `ListAgents` applies to `GET /v1/agents`, the route that lists agents. An agent's versions are grouped with the route for a single agent, `GET /v1/agents/{id}`, so the permission to allow or deny for either of those reads is `GetAgent`.